**Commercial Customers collection: training and retention articles**

The Commercial Customers collection in the Anthropic Privacy Center (privacy.claude.com), which covers the API, the Console, and the Team and Enterprise plans, includes these articles on model training and data retention:

- "Is my data used for model training?"
- "How do you use personal data in model training?"
- "How long do you store my organization's data?"
- "Data retention practices for Covered Models"

The first two deal with training, and the last two deal with storage time and retention.